A woman who runs a small online shop for garden tools pays for search ads on Bing and suspects that part of her money goes to clicks from searches that never lead to a sale. She is also unsure whether her sales are being counted correctly. Microsoft Ads Optimizer, a plugin in the Claude marketplace made by Automations.app, addresses both doubts. It audits Microsoft Advertising (Bing Ads) campaigns, finds search-term waste, and validates UET (Universal Event Tracking) and conversion tracking. It also drafts PPC (pay-per-click) improvements for three campaign types: Search, Shopping and Performance Max. The improvements come as drafts, since all 11 of the plugin's agent skills are read-only. To start, she opens the plugin's page in the Claude marketplace and selects "Add to Claude".